During code review of a snow-plow dispatch system, someone asks what happens in two edge cases: Claude names a function the code does not handle, or the parsed arguments come back empty. The current method would run the weather lookup regardless and could hit a `NullPointerException`.

A small dispatcher built on the Anthropic Java SDK's beta `BetaToolUseBlock` covers both:

```java
private static Object callTool(BetaToolUseBlock toolUseBlock) {
    if (!"get_weather".equals(toolUseBlock.name())) {
        throw new IllegalArgumentException("Unknown tool: " + toolUseBlock.name());
    }

    GetWeather tool = toolUseBlock.input(GetWeather.class);
    return tool != null ? tool.execute() : new Weather("unknown");
}
```

The name check uses `get_weather`, the snake-case name the SDK derives from the `GetWeather` tool class, and any other name raises an exception that reports it. When `input(...)` yields `null`, the method returns a fallback `Weather`, the app's result class, whose temperature is "unknown". The returned `Object` goes to `contentAsJson(Object)` as the tool's result.